"Researches a question end to end. A copy can be spawned to own one well-scoped sub-question." That wording explains both what a research agent does and what purpose a duplicate of it serves. In Claude Managed Agents (beta), such text goes in the `description` of an agent that lists `{"type": "self"}` in its roster. The Python SDK accepts it together with `name="Research assistant"`, `model="claude-opus-5-6"`, a `system` prompt, `tools` and the `multiagent` block, all as arguments of `client.beta.agents.create`.